**Matching sandboxes to customers in Linked billing**

One sandbox, one customer's token: a back end that runs agent sandboxes for several Linked billing customers sends each sandbox only the OAuth access token of the customer that it serves. The matching has to come from somewhere, and values supplied by the sandbox are ruled out. A customer name or ID arriving in a request from the sandbox must never decide the matter. Under Claude Platform OAuth, which is a Beta Service, the back end makes this decision from the sandbox's own identity, such as its pod identity.